**Runbook: a stage of a Claude latency search cost more than planned**

*Applies to:* a measured search that compares many latency changes to a Claude API workload on an eval, under an approved measuring budget.

**1. Re-price.** The plan's price is meant to be updated from what each stage cost. Redo the figures, and restate whether dollars or minutes is the limit that binds.

**2. Leave the reserve alone.** The held-back money pays for the final re-run: one fresh full pass over the eval, plus two rounds of removing each kept change once. Cut the plan before cutting this.

**3. Locate the search on the spending ladder.** With what remains outside the reserve, work downward and stop at the rung where it runs out.

| Rung | Spend on |
|---|---|
| 1 | Single-request, log and count routes, caching first |
| 2 | Quick first pass over the model configurations (model x effort x thinking) |
| 3 | First full pass of the configurations still in |
| 4 | Later passes of those configurations |
| 5 | Changes measured alone on the eval, by expected saving |
| 6 | Combinations (sets of changes switched on together) |

An overrun therefore removes combinations before anything else.

**4. Make the remaining passes cheaper.** Anything that lowers the cost of later runs goes first; where input tokens dominate what a run costs, that means caching. If a pass is still too expensive, shrink its slice of tasks.

**Do not** remove the baseline from a pass to save money. The baseline is the current setup, run side by side and interleaved with the candidates, and it stays in every pass however small the budget becomes.